**Admin API: IP allowlist management (beta)**

The Admin API can manage an organization's IP allowlist, a capability that launched in beta on December 9, 2026. It supports two operations: reading the allowlist and replacing it. The capability covers two kinds of organization, namely Claude Console organizations and Claude Enterprise (claude.ai) organizations. It comes with its own credential requirements, a beta header, and limits.